For the Claude memory tool, the applicable endpoint under data handling is `/v1/messages` with the `memory` tool. That path is the Messages API endpoint, and two terms cover such requests: eligibility for zero data retention, with restrictions applying to Covered Models, and eligibility for HIPAA readiness. The `memory` tool lets Claude request create, read, update and delete operations on persistent files, which the developer's application then runs client-side.